**Q: Evaluating my ticket classifier against the Claude API is slow. What limits the speed in the Cookbook notebook, and can I turn it up?**

Look at `MAXIMUM_CONCURRENT_REQUESTS`. In the Claude Cookbook guide "Classification with Claude" (May 19, 2024), this Python constant caps how many API requests run at once during evaluation, and the cap exists because of rate limits. It is the default for the `batch_size` parameter of the guide's `evaluate` function.

Check the value in your own copy, because the guide is inconsistent: its text says the constant is set to 1 by default, while its code sets it to 5.

```python
MAXIMUM_CONCURRENT_REQUESTS = 5
```

If you have a higher usage tier, you can increase the value to speed up evaluation. The rate limits documentation lists the limits for each usage tier, so consult it for yours before picking a number.